How many beta headers must a Messages API request carry to give Claude an advisory token total for an agentic loop? Exactly one. The feature, called task budgets, has not left beta, and only select models support it, Claude Opus 5.6 and Claude Haiku 5.5 among them on the Claude API. A request therefore needs a supported model and the opt-in value, which the Python SDK sends through the `betas` list of `client.beta.messages.stream`. The value to send is `task-budgets-2026-03-13`.